**Why do the Anthropic Terraform examples have empty braces everywhere, like `{ auto = {} }`? It looks like a typo.**

It is deliberate. The `anthropics/anthropic` provider (in beta) writes tagged objects with the type name as the key. A Claude API request body says `{"type": "auto"}`, and the same value in HCL is `{ auto = {} }`.

Keying also shows up in an agent's toolset, where each `configs` entry is keyed by the name of the tool it configures:

```hcl
configs = [
  { web_fetch = { enabled = false } },
  { web_search = { enabled = false } },
]
```

Entries in `tools` are keyed by type too, as in `{ agent_toolset_20260401 = {} }`. Because the shapes can differ from the API's, take arguments from each resource's Terraform Registry page rather than pasting request bodies.